Which kinds of work do businesses actually send to AI first? A strategy manager at a distribution company asks this while choosing a starting project.

Anthropic's 2025 Economic Index found that 44% of Claude's API traffic, nearly half, mapped to computer and mathematical tasks. The 2026 State of AI Agents Report describes usage as concentrated in predictable places and says its own survey reflected the same pattern. Nearly all organizations in that survey were adopting coding agents, followed by similarly quantitative tasks, including supply chain optimization and financial planning. For a distributor, those two quantitative areas are the ones the survey names right after coding, which gives the manager a short list of where other organizations had gone.